Unanswered Safety Cases have a cost: if Anthropic also can't reach the platform, the end customer might lose access to the models that Enterprise Frontier Safeguards (EFS) covers. A company serving Claude through Amazon Bedrock therefore needs to hear when automated review flags possible misuse and a Case file shows up in the bucket. The alert setup described for Claude Platform doesn't apply in this setting. On Bedrock, the way to be alerted is S3 event notifications.